**We use Anthropic-managed git for self-hosted Claude Code sessions. Once we add an Agent Proxy, does GitHub traffic still use the WebSocket, or does it stay away from Anthropic?**

Neither. Without an Agent Proxy, a session on Anthropic-managed git has its child Claude Code process open a WebSocket to `api.anthropic.com` that carries github.com traffic from `git` and `gh`. Behind a self-hosted Agent Proxy, the credential-adding proxy you run in your network, the proxy relays GitHub traffic to Anthropic in place of that WebSocket. Anthropic therefore receives the relayed GitHub traffic, and what it receives through the proxy can include secrets that sessions send.

Claude Code self-hosted environments are in public beta on Team and Enterprise plans. The Agent Proxy is also in public beta and needs Claude Tag.